Streams keep stalling on an internet radio station's web player, and an engineer asks `claude-sonnet-5-6` to look at the page's network activity. Claude can click and read the player, yet no such action is on offer. The engineer considers switching on every extra at once.

That gap is the default behavior of the browser use tool. A plain entry in `tools` provides 27 member tools:

```json
{ "type": "browser_toolset_20260801" }
```

Four others, `read_network`, `read_console`, `javascript_exec`, and `file_upload`, are disabled and appear only after you enable them. The radio task calls for `read_network`, and perhaps `read_console`. Leave `javascript_exec` and `file_upload` off unless the task needs them; this is a security precaution, because Claude acts on open-web content where any page can carry text written to manipulate it.